Each Claude API request that a platform makes for an Enterprise Frontier Safeguards (EFS) customer has to identify that customer and travel through the right workspace for them. The identification is the ID of the user profile that the platform created for the customer, and it goes in the header named `anthropic-user-profile-id`. If this is the first customer the platform has onboarded to EFS, verification of the setup comes before any real traffic.